A skill for rescheduling deliveries scores lower than Hana would like, and she has been rewording it by hand without a steady method. She also wants to improve a tool's wording and is tempted to tackle both together.

Under the heading "Tune, then trim cost", Step 5 (Upkeep) of Anthropic's single-agent-loop-kit offers this command:

```
/claude-api hillclimb
```

It iterates on a skill or a tool description against the eval, the scored test on which the kit measures each change before and after. The kit attaches one piece of advice: give it one target at a time. Hana should therefore point it at the rescheduling skill first and leave the tool description for a separate run.